It's late on a Friday, and the only person who can issue credentials at a car wash franchise has gone home. The developer connecting the booking system to Claude just watched the install stop with a 503 and wonders whether the work is stuck until Monday.

It doesn't depend on that person. When the setup component of an MCP tunnel in Claude Enterprise fails with status 503, the fix is to run setup again later with the same setup token. No new token is needed.

Confirm the status before waiting: the setup log shows `init failed` with the cause, and the status that follows `registering certificate` decides the fix. Other errors do call for a new token, such as a 403 with `Permission denied` or the message `it has no credential`.